**Briefing: the agent security review notebook in claude-cookbooks**

**Purpose.** `CMA_agent_security_review.ipynb` is a cookbook notebook for Claude Managed Agents, Anthropic's hosted runtime for stateful, tool-using agents. It reviews finished agent sessions for actions that fall outside an agent's limits.

**Inputs.** The notebook reads `agent_log_review/`, a subdirectory of `managed_agents/example_data/`. It contains twenty example sessions in three formats:

- ten Managed Agents exports
- six Messages API logs
- four Agent SDK logs

Alongside the sessions are a description template, the review prompt, a verdict schema, 60 rules and `REFERENCE.md`.

**Setup.** These files are checked into the repository, as is everything else in the example data directory. The purpose of checking them in is to let the cookbook run end to end with no database to stand up, no API signup and no credentials other than `ANTHROPIC_API_KEY`.

**Time and cost.** Parts 1 and 2 run offline and finish in seconds. Part 3, the review itself, is the only part that calls a model, and it takes about ten minutes. The estimated cost of reading the twenty example sessions, at list prices, depends on the model:

| Model | Estimated cost |
|---|---|
| Claude Haiku 5.5 (the default) | $0.09 |
| Claude Opus 5.5 | $2.79 |

**How it differs from its neighbors.** Part 3 is the single exception to the rule that everything in `managed_agents/example_data/` runs offline. Elsewhere in the directory, the mock command-line tools read and write local JSON instead of making network calls, and the test runners are plain `python3 -c` invocations.